Developers working with the Zoom Meeting SDK on the web commonly ask three things: whether the whole UI can be customized, how to take away the Participants, Audio, Video or Share buttons, and how to keep meeting info, the passcode or the invite URL out of view. Questions of this kind are handled in the partner-built Zoom plugin for Claude, part of the anthropics/knowledge-work-plugins repository on GitHub. The relevant meeting-sdk web reference carries the title "Web Component View: UI Customization and Limitations".